`slab/` and `safeguards-data/slab/` give the most direct evidence that an Enterprise Frontier Safeguards (EFS, beta) customer-owned Amazon S3 bucket still works. Send requests to the workspace and check that new objects keep appearing under them. A failure email isn't something to wait for, and the bucket's status shouldn't be trusted on its own. One caveat: when the storage destination was chosen for the workspace only in the last few hours, empty prefixes might mean that the change hasn't taken effect yet.